A people-operations analyst wants her team's notices to say "Jane Smith joined" and "Jane Smith left" whenever someone is added to or removed from the company's Zoom account. Her joining notices work, but she is unsure whether the leaving message includes a name.

The examples in the Zoom plugin's WebSockets event reference (a partner-built Claude plugin in Anthropic's knowledge-work-plugins repository) show the difference. The example `user.created` payload object contains `id`, `first_name`, `last_name`, `email`, `type` and `created_at`. The example `user.deleted` payload object contains just `id` and `email`:

```json
"object": {
  "id": "user789",
  "email": "jane.smith@example.com"
}
```

With no name fields in that example, she can store the names when `user.created` arrives, keyed by `id`, and look them up when `user.deleted` comes in for the same `id`.